**Keeping the participant UI in step with a session**

As people arrive, leave, rename themselves or mute, a web Zoom Video SDK app has to update its interface. The Session Join Pattern in the Zoom plugin for Claude creates containers for arrivals and calls `stream.detachVideo(user.userId)` for each person who left, working in both cases from a payload that is an array of users. Arrivals come through `user-added`, departures through `user-removed`, and changes such as name or mute through `user-updated`.

```javascript
client.on('user-added', (payload) => {
  console.log('User(s) joined:', payload.map(u => u.displayName));
  // Create UI containers for new users
});

client.on('user-updated', (payload) => {
  console.log('User(s) updated:', payload);
  // Update UI state
});
```